**Empty before-and-after values in a user settings activity**

A personal settings change in Anthropic's Compliance API feed may arrive with `previous_value` and `current_value` set to null, or with those fields missing altogether. That is expected for one setting in particular. If the activity also has a null `organization_id`, both values are guaranteed to be null for it. The setting is `mcp_tools_enabled`, reported under the activity type `claude_user_settings_updated`.